**Q: `claude mcp xaa` no longer works in Claude Code. What replaced it?**

Normal OAuth sign-in replaced it. Claude Code 2.1.352 (December 17, 2026) removed the experimental `CLAUDE_CODE_ENABLE_XAA` sign-in for MCP servers. The removal covered these related pieces:

- the `claude mcp xaa` command
- the `--xaa` flag
- `oauth.xaa`
- `xaaIdp`

MCP servers that relied on this experimental sign-in moved to the normal OAuth sign-in in `/mcp`. To sign in to such a server, open the MCP menu in a Claude Code session and complete the OAuth sign-in there:

```
/mcp
```